**Who opens a tunnel's page, and when a rerun or revocation is appropriate**

An administrator tempted to rerun setup or revoke a certificate authority (CA) on a Claude Enterprise MCP tunnel should first confirm that a step or fix calls for it, because that is the only time to take either action. The person who opens the tunnel's page in claude.ai is an Owner or Primary Owner. That person finds it at https://claude.ai/admin-settings/tunnels, the screen named **Organization settings > Tunnels**.